**I assumed a database restore of self-hosted Claude Managed Agents only rewinds session history. So why is an agent that I archived active again?**

The restore reaches further than sessions. Your agents, environments, vault credentials, and sessions all return to the state that they had in the backup. If you archived the agent after the backup was taken, the restored database has no record of that change.

The fix is to redo the work: repeat the changes that you made after the backup, which here means archiving that agent again. Do this once the old release's server is running and your client points at it, but before you start the sandboxes. The server is started alone so that these records can be corrected first.